`created_at` and `webhook-timestamp` answer separate questions about a Claude Managed Agents webhook, the signed HTTPS notification Anthropic sends when a resource changes state. The first is a field in the JSON body and gives the time the event occurred, for instance `"created_at": "2026-03-18T14:05:22Z"` for a session that went idle. The second is an HTTP header and is the clock for the delivery attempt carrying that body. Reading `created_at` as the send time is a mistake, since it says nothing about when Anthropic tried to reach the endpoint.